Counting entries in a final ranking, Rafael, a consultant preparing a model recommendation for a client, finds 32 where he expected 36. He wants to be sure that nothing was lost by accident.

The ranking belongs to the Claude Cookbooks latency optimization notebook, and it draws on `race.jsonl`, the final run, which holds 36 settings. The notebook deliberately leaves out Haiku 5.5 at `low` effort and ranks the other 32. Its reason is that Haiku 5.5 at `low` fell short of the notebook's 95% bar on the baseline loop.

Four settings drop out, which fits the design of the run: each of the 9 shortlisted model settings was run with prefetch and bigger pages on or off. Rafael should report the exclusion with its scope: it concerns Haiku 5.5 at `low` effort, judged on the baseline loop against the notebook's own bar.